`CreateEmptyApplicationBuilder` creates the host builder for a C# Model Context Protocol (MCP) server in a way that ensures no additional messages are written to the console. It should be used instead of `CreateDefaultBuilder`. The choice is only necessary when the server uses the STDIO (standard input/output) transport, where writes to stdout corrupt the JSON-RPC messages.

```csharp
var builder = Host.CreateEmptyApplicationBuilder(settings: null);
```